Early use of something experimental, or of a new model capability, is possible on the Claude API ahead of its arrival in the standard API. Take notifications about Claude Managed Agents sessions, delivered as webhooks so that no polling is needed: these are in beta and require the value `managed-agents-2026-04-01`. The mechanism that grants such access, and that this value is an instance of, is the beta header.